To give a whole engineering organization one common way of developing software, a company can package the process as a plugin of standardized skills for Claude Code. That is the form taken by the standardized software development lifecycle at Garner Health, a healthcare technology company. Anthropic described the arrangement in "Running auto mode in production," an article by Molly Vorwerck dated August 7, 2026, which also covered how teams at Nuro and Gusto use Claude Code's auto mode.